**Rejecting bad tokens before a TypeScript upload tool runs**

A Claude connector that accepts file uploads has to turn away four kinds of request: no token, an invalid token, an expired token, and a token issued for another server. Each gets a `401` naming the server's discovery metadata. A request with a valid token passes with `req.auth` set, which handlers see as `ctx.http?.authInfo`. In Anthropic's TypeScript sample for the experimental `io.modelcontextprotocol/files` MCP extension, this is the job of Express middleware that you define yourself under the name `signIn`.

```ts
const app = express();
app.use("/mcp", signIn);
```